# Troubleshooting: Claude Summarizes Both Documents or Guesses Which One You Meant

**Applies to:** apps on Claude Platform that send Claude a prompt containing instructions and two similar documents.

**Symptom 1: the summary blends two versions.** A shop asks Claude to summarize its new returns policy, and the help center ends up showing both a 30-day and a 45-day deadline.

*Cause:* the old and new policies were pasted in sequence with no labels. Unable to tell which is new, Claude might cover both to be safe.

*Fix:* add XML tags, which are labels in angle brackets placed around each part. Put the old text between `<old_policy>` and `</old_policy>`, and the new text between `<new_policy>` and `</new_policy>`. The request itself can sit between `<instructions>` and `</instructions>`, which separates it from the reading material.

**Symptom 2: the reply begins with an assumption.** Claude writes "I'm assuming Text 2 is the new policy."

*Cause:* the prompt has tags, but they are generic ones such as `<text_1>` and `<text_2>`. These reveal where each policy starts and ends, yet they don't identify either one. A correct guess this time can be followed by a wrong guess later.

*Fix:* rename the tags to `<old_policy>` and `<new_policy>`.

**Checking the fix.** Save Claude's reply to the untagged prompt. Add descriptive tags and leave the remaining wording alone, then resend with identical policy text. Read the two replies side by side to see whether Claude confused any parts, such as by summarizing the wrong policy. Since replies vary, treat this single comparison as a first check.